The schema of a `book_slot` tool in a gym-scheduling assistant gets revised mid-conversation whenever a class type changes, with the tool name staying the same. The assistant runs on Claude Opus 5.5 through the Claude API, and the team cannot adopt the `inline-tools-2026-09-15` beta. Weeks of attempted rewrites have gone nowhere.

Under preserved thinking, the API checks each replayed `thinking` block against the `system` prompt, `tools` and messages that produced it. Without that beta, a same-name definition change has no natural append-only form, so the fix is a decision. The team measures what the edit costs, then picks a production value for `prefix_mismatch_behavior` and sets it explicitly. `"error"` fails loudly, while `"drop_block"` loses reasoning after the edit and keeps serving. Because this cause stays unfixed, `"error"` is ruled out in production. Whichever value runs, they log `input_transformations` or the 400 errors and record the cause as measured and decided.